**What an unconfigured Anthropic SDK client does with OpenTelemetry**

Create an Anthropic SDK client with no tracing options and no tracing environment variables, and it behaves as follows. It emits spans, which go to the tracer provider (OpenTelemetry's span-creating object) that the application registered. It sends trace context and baggage headers with requests, because propagation is on. It attaches no conversation ID. Prompts and responses stay out of spans, since the content mode is `metadata_only`. The content limit for each span is 0.75 MB, and the option that changes this limit is `traces.max_content_bytes`.